**About 1 second for a week, 5 seconds for a year**

Turning a week of Claude Code session history into an impact report takes about 1 second, and doing the same for a full year takes 5 seconds. In either case the wait is a few seconds. These timings are the ones stated in the README of Receipts, the plugin in Anthropic's `claude-plugins-official` marketplace that builds the report.